**We gate scripts and uploads. So a human signs off on anything important, correct?** *Our agent reorders office supplies through Claude's browser toolset (TypeScript SDK).*

Not correct, for two reasons. First, placing an order, sending a message or accepting terms happens through ordinary members such as `left_click` and `type`. The `confirm` approval callable can't identify those actions from the member name, so a gate on `javascript_exec` and `file_upload` lets a checkout click through. To have a person approve orders, ask about those members too:

```typescript
const GATED = new Set(["javascript_exec", "file_upload", "left_click", "type"]);
```

Second, an approval covers the page as the last state report showed it, and the page can change before the call runs. Both limits apply to the beta browser toolset in the Python and TypeScript SDKs.